A user quits a coding session during a four-minute test run and reopens the saved history the next morning. Claude might now wait for test output that no process will ever send. On the Claude Messages API, this risk comes from async tools: the slow call was answered early as in progress, and nothing closed it afterward. One question decides the fix when work stops. If the true outcome can still be sent, the call may stay open. If it can't, the application should close the call with a `failed` result, so that its latest `tool_result` no longer has the status `running`.